# Questions and answers: replacing a request hook on the self-hosted Agent Proxy

The request hook is the `request` executable that Claude Code's self-hosted Agent Proxy runs to pass, block, or answer requests.

**Can I overwrite the hook that the proxy is using?** No. The proxy runs `request` on each request, so install the new version where the running proxy doesn't use it yet: a new root-owned hooks folder or a new ConfigMap.

**Can I try it before I read it?** Reading comes first, even before a test run. Read the entire installed `request` file, or the ConfigMap's `request` data, and any file that it runs. Check it against the rules for a request hook, and then test.

**What does the test look like?** Before the proxy starts with the hook, pipe in a sample request as the proxy's account, with both `CLAUDE_AGENT_PROXY_*` variables set. Replace `<hooks folder>` with the path of the install folder:

```sh
printf '%s\r\n' 'GET https://git.example.com:443/ HTTP/1.1' 'Host: git.example.com' '' | env -i PATH=/usr/local/bin:/usr/bin:/bin CLAUDE_AGENT_PROXY_REQUEST_ID=0 CLAUDE_AGENT_PROXY_BODY_TRUNCATED=0 <hooks folder>/request
```

**How does the new hook take effect?** Point `SELF_HOSTED_AGENT_PROXY_HOOKS_DIR` at the new folder, or the pod's mount at the new ConfigMap, and restart the proxy. In Kubernetes, roll out the changed pod spec and wait for the rollout. A proxy that stays down longer than a runner's lease can cause the runner to exit and interrupt its sessions.

**Does a hook need disk space?** Yes. Request bodies and hook output pass through files in `TMPDIR`, by default `/tmp`. Use a disk you trust, with space for `SELF_HOSTED_AGENT_PROXY_HOOK_MAX_PROCESSES` bodies at the hook's body limit, plus that output.